**Does a model ID change between the Google Cloud offerings?**

Not for Claude 4.6 and later models, whose Claude API IDs apply on either offering. For earlier models the answer depends on the destination. The Claude API ID, for example `claude-haiku-4-5-20251001`, stays intact on Claude Models on Google Cloud (Anthropic managed). Replacing the hyphen ahead of the snapshot date with `@`, which yields `claude-haiku-4-5@20251001`, produces the ID for Claude Models on Google Cloud (Google managed).